# Questions operators ask about running Claude Code's Agent Proxy on Kubernetes

The self-hosted Agent Proxy is the component that Claude Code's self-hosted runners register through by default. While it is down, those runners can't start and their API calls fail.

**What address should runners use when pods get replaced?**
The address of a Kubernetes Service or internal load balancer in front of the pod, which stays constant across replacements. The example uses a `ClusterIP` Service for runners in the same cluster, and runners elsewhere need the internal load balancer. The pod should have no public address.

**We started from the single-replica example. What changes for three replicas?**
Two fields in the Deployment and one in the Service. Increase `replicas`, switch the strategy away from `Recreate`, and take `publishNotReadyAddresses` out of the Service.

```yaml
spec:
  replicas: 3
  strategy:
    type: RollingUpdate
```

A session can then reach any replica behind the Service or load balancer.

**How do we keep a way back during an update?**
The example references its image by `sha256` digest. Retain the earlier digest, and keep its image available, until you have seen a session work through the new pod.

**Should outbound traffic be on an allowlist?**
The recommended setup leaves egress open and blocks the ranges that sessions have no need for. Where an allowlist is needed, add the outbound paths documented for the proxy, but without `claude.ai` and `downloads.claude.ai`.

**Our pod has a cloud identity of its own. Does that affect the egress rules?**
Yes. The endpoint that hands out that identity's credentials has to remain reachable from the pod.